Handed a blank whiteboard, a new hire at an elevator-maintenance software firm must draw how a building-services customer agrees to pay for the Claude usage in the product. He doesn't know how many boxes to draw or which library pattern applies.

For Linked billing on Claude Platform OAuth, the drawing has three participants. The customer's browser is where a person clicks, signs in, and approves. The product's back end starts the redirect and later trades a one-time code for a connection ID and OAuth tokens. The third box is `auth.claude.com`, which hosts Claude's approval page and handles that code exchange.

The pattern is a known one: the OAuth authorization code flow with PKCE. Claude Platform OAuth is in beta, so its endpoints, parameters, and behavior can change.